Suppose an agent in Claude Managed Agents needs a Notion API key, and the real value should stay out of its sandbox. The key goes into a vault, the platform's credential store, together with a name, the hosts that may receive it and the request parts it may fill. The sandbox sees only an opaque placeholder. That kind of record is a credential whose `auth.type` is `environment_variable`, and it requires Anthropic-managed egress, which rules out self-hosted sandboxes.

```json
{
  "display_name": "Notion API key for sandbox",
  "auth": {
    "type": "environment_variable",
    "secret_name": "NOTION_API_KEY",
    "secret_value": "ntn_your-secret-here",
    "networking": { "type": "limited", "allowed_hosts": ["api.notion.com"] },
    "injection_location": { "header": true, "body": false }
  }
}
```